**The `target` attribute of an Anthropic federation rule**

`target` describes what an Anthropic federation rule targets, and it is read-only on the `anthropic_federation_rule` Terraform data source. Its `type` should be checked before the other fields are read. When `type` is `service_account`, tokens minted via the rule act as that service account. The nested `target.service_account` has two fields: `service_account_id`, the tagged ID of the service account to mint tokens for, and `service_account_name`, the display name at read time, which is ignored on writes.